`{ asApp: true }` is an option of `$.mcp.call`, added for Mods in Claude Code 2.1.353. With it, a Mod can call MCP tools that are marked app-only. A tool carries that mark through this metadata:

```
_meta.ui.visibility: ["app"]
```

The option doesn't expose such tools to the model, and app-only tools stay hidden from it.